`A`, `B` and `C` are token counts that the Claude API uses to price a request mixing 1-hour and 5-minute prompt cache lifetimes (TTLs). `A` marks the last cache hit and is 0 when nothing hits. `B` marks the last 1-hour `cache_control` block after `A`, and equals `A` when there is no such block. `C` marks the last `cache_control` block. The resulting charges are cache read tokens for `A`, 1-hour cache write tokens for `(B - A)`, and 5-minute cache write tokens for `(C - B)`.